**One endpoint in our Claude API app has no eval coverage. I'd like to add caching and tighten its budget. Both fine?**

Only the first. Prompt caching is a free win, meaning it lowers cost without lowering output quality, so you can apply it there, measure it on cost alone, and say plainly that quality wasn't validated. A budget is a tradeoff, like effort and model choice: it exchanges cost for intelligence and needs eval evidence first. On an uncovered path, or when no outcome check exists anywhere, write it up as a proposal and leave it unapplied. Reading a handful of real answers before and after is a reasonable gate for the caching diff, but such a spot-check never clears a tradeoff.